`system`, `messages`, `tools`, `tool_choice`, `thinking`, `cache_control`, `output_config`, `mcp_servers`, `context_management` and `container` must match between a refused Claude API request and the retry that redeems its fallback credit token (beta). The comparison runs on the parsed requests, which makes whitespace and key order irrelevant. Earlier turns keep their `thinking`, `redacted_thinking` and `connector_text` blocks, since the API handles those itself. A few narrow exceptions exist for `thinking` and parts of `output_config`.